A marketing coordinator wants staff to put the company's branded backdrop behind them on Zoom calls with one click, and take it off again just as easily. The in-house developer also plans a small settings panel for cameras and mirrored video.

The Media APIs of the Zoom Apps SDK (`@zoom/appssdk`) include four methods for cameras and video. The API reference in the Zoom plugin for Claude gives them as follows:

```javascript
const { cameras } = await zoomSdk.listCameras();
await zoomSdk.setVirtualBackground({ imageData: 'base64-data' });
await zoomSdk.removeVirtualBackground();
await zoomSdk.setVideoMirrorEffect({ mirrorMyVideo: true });
```

The backdrop goes to `setVirtualBackground` as base64 image data in the `imageData` field, where `'base64-data'` is a placeholder. `removeVirtualBackground()` needs no arguments. For the settings panel, `listCameras()` returns `{ cameras }`, and `setVideoMirrorEffect` takes the option `mirrorMyVideo`, set to `true` in the example.